The Ubersuggest plugin, according to its Claude marketplace listing, brings search engine optimization (SEO) research directly into Claude. A user asks a question in plain language and receives real search data in reply. The listing says this data comes from the same dataset that powers ubersuggest.com, and it describes the experience with the phrase "no dashboards, no exports."